**Briefing: the Mac Disk Cleaner plugin**

Mac Disk Cleaner is a plugin listed in the Claude marketplace, at claude.com/marketplace/plugins/mac-disk-cleaner. Its purpose is to free up disk space on a Mac, and its listing describes three ways it does this:

1. It clears caches.
2. It finds large files.
3. It gives storage recommendations, which the listing calls "smart storage recommendations."

The listing's own description reads: "Free up disk space on Mac by clearing caches, finding large files, and getting smart storage recommendations. Works in any language." The final sentence is the listing's claim about language support, and it comes without a list of particular languages.

Under the heading "What's included," the listing names two components that come with the plugin. One is called `disk-explorer` and the other is called `mac-cleanup`. The listing gives these two names without describing each component separately, so the three functions above are attributed to Mac Disk Cleaner as a whole.

The listing page also carries an "Add to Claude" link, which opens in a new tab.